**nCino Mortgage Admin MCP: An Overview**

nCino Mortgage Admin MCP is a plugin listed in the Claude marketplace on claude.com. It is aimed at administrators, and its purpose is to let them manage nCino Mortgage users and org structure directly from Claude. The "MCP" in its name stands for Model Context Protocol. The marketplace listing says that the plugin is built on this open protocol and that it connects with no custom integration code.

The plugin moves administrative work from the console into a conversation. Instead of clicking through the console, an administrator talks with Claude to onboard loan officers and team members, add and update state licenses, assign people to branches and regions, and restructure the org.

These abilities are exposed as named tools. Several of them deal with the organization rather than with an individual employee. The plugin includes `ncino_mortgage_create_organization` and `ncino_mortgage_get_organization`, along with `ncino_mortgage_get_my_company` and `ncino_mortgage_get_job`.

Partners form another group in the tool list. The partner tools include:

- `ncino_mortgage_create_partner`
- `ncino_mortgage_get_partner`
- `ncino_mortgage_disable_partner`
- `ncino_mortgage_enable_partner`

Each of these names pairs a verb, such as create, get, disable or enable, with the kind of record involved, such as an organization or a partner.